**Q: Does Claude compose its whole answer at once and then send it back? I always assumed that it did.**

No, Claude builds the answer token by token, where a token is a small chunk of text. Generation has three phases. Tokenization breaks your input into smaller chunks. Prediction calculates probabilities for the possible next tokens. Sampling then selects one token based on those probabilities. This repeats for each token until the response is complete.

As an illustration, after a prompt like "What do you think?", Claude might give "about" a 30% chance of coming next, "would" 20%, "of", "is" and "when" 10% each, and "makes" and "we" 5% each. The temperature parameter influences these probabilities before a token is picked.